**Evidence for agents with many tools**

*We run an agent with dozens of tools. Any measured numbers on programmatic tool calling, and does accuracy suffer?*

Anthropic measured this in an internal evaluation on a production Claude model, using a project-management agent benchmark with 75 tools. Turning on programmatic tool calling lowered billed input tokens by roughly 38 percent, and task accuracy did not change.

The feature lets Claude call your tools from code in a code execution container on the Claude API, with tool version `code_execution_20260120` or later, so tool results are processed in code and only the final output enters the context. Your own savings depend on the shape of your workload, so 38 percent is that benchmark's result and not a guarantee.